An engineering manager notices that the automated review comments on her team's pull requests no longer mention type mismatches. She also has to explain to finance which pull requests cost the most to review last month.

Both relate to Code Review changes in Claude Code 2.1.353. Code Review stopped looking for errors that a compiler or type checker would catch, so that its comments focus on bugs that show up when the code runs.

For the finance question, the cost CSV in Code Review admin settings gained a "Pull request" choice. It produces one row for each pull request reviewed in the dates she chooses, with its review count and cost. She selects last month's dates and that choice to get the breakdown.